"Why do I only ever get today's text?" asks a developer on a tabletop-campaign companion app. Her agent keeps a running file of world lore, a player insists that a city's name changed last month, and fetching the file shows only the newest name.

This is how Claude Managed Agents memory stores (public beta) work. A memory is one text file in a store, and `memories.retrieve` always returns its current head, meaning the latest state. History sits behind separate endpoints for memory versions, the immutable snapshots created on every mutation. The Python SDK exposes them under `client.beta.memory_stores.memory_versions`:

```python
# current state
mem = client.beta.memory_stores.memories.retrieve(memory_id, memory_store_id=store.id)

# history
for v in client.beta.memory_stores.memory_versions.list(
    store.id, memory_id=mem.id, view="full"
):
    print(v.id, v.content)
```

Version listings are metadata-only by default, so `view="full"` is what brings back the older lore text.